A `.claude/skills/steward/SKILL.md` file containing the rule "Leave comments from human reviewers to the author." can be tested to confirm that PR Steward, Claude's agent for GitHub pull requests, follows it:

1. After the file reaches the default branch, open a test pull request.
2. Comment `@claude steward` if the `claude-pr-steward-watching` label doesn't appear by itself.
3. With the label on, have a teammate leave a review comment.

PR Steward should push no fix for that review comment, since the rule leaves it to the author.